Five files make up the "Required Qt5 Libraries" list for a Linux build, covering Core, Gui, Network, Qml and Quick:

- `libQt5Core.so.5`
- `libQt5Gui.so.5`
- `libQt5Network.so.5`
- `libQt5Qml.so.5`
- `libQt5Quick.so.5`

The product that requires them is the Zoom Video SDK for Linux, which must use its bundled copies instead of system Qt5. The list appears in `qt-dependencies.md`, a troubleshooting guide in the video-sdk skill of the partner-built Zoom plugin in the knowledge-work-plugins repository.